**Q: I've got OpenTelemetry running in our Ruby service already. Where do I hand the Anthropic client my tracer provider and adjust its tracing settings?**

Both go in the `open_telemetry:` option of `Anthropic::Client.new`. That option of the Anthropic Ruby SDK accepts a hash, with keys such as `tracer_provider:` and `traces:`.

```ruby
client = Anthropic::Client.new(open_telemetry: {tracer_provider: OpenTelemetry.tracer_provider, traces: {content_mode: :content}})
```

In this example, `tracer_provider:` receives `OpenTelemetry.tracer_provider`, and `traces:` holds a nested hash that sets the content mode to `:content`. The settings are given when the client is constructed, so they configure tracing for that client. Make sure the tracer provider is registered before the first Claude API call you want traced.